Someone who wants a terminal-based assistant to draft documentation, run a build, look through files or research a topic can use the same tool that they would pick for writing software. That tool is Claude Code. Although its strongest area is coding, the practical boundary of its help is the command line itself: when a job can be done there, Claude Code can assist with it.